# Troubleshooting: My Anthropic Invoice in Japan Is 10% Higher

**Symptom.** A customer in Japan finds that an Anthropic invoice from April 1, 2026 or later totals 10% more than the plan price.

**Cause.** The extra amount is Japanese consumption tax (JCT). Starting April 1, 2026, Anthropic adds 10% JCT to all plan prices for Japanese customers, and every invoice from that date onwards carries it. The charge exists because Japan's Consumption Tax Act requires overseas providers of digital services to tax customers in Japan, and Anthropic complies with that obligation.

**"Would a different plan avoid the charge?"**
It would not. The tax is added to the prices of all plans.

**"I see an amount in yen. Did my billing currency change?"**
Your billing currency is unchanged. The yen figure is the JCT amount, which Anthropic shows in Japanese Yen (JPY) on the Tax Qualified Invoice (TQI).

**"I pay for this myself, for personal use. Can I claim a credit for the tax?"**
Individual customers cannot receive input tax credits, which are credits for consumption tax paid on purchases. A person using Anthropic services for personal purposes is responsible for the consumption tax, just as with other services in Japan.

**Resolution.** A 10% addition on a Japanese customer's invoice from April 1, 2026 onwards is the expected consumption tax and does not indicate a billing error.